Earlier parts of a long Claude conversation stay available after Claude has summarized them. Someone who mentions a point from the start of the chat is referring to history that was kept in full, which Claude can still reference. The summarizing comes from automatic context management, which requires code execution to be enabled and acts when a chat gets close to the context window limit, the most information Claude can work with in one conversation.